The "Tool or teammate?" exercise, part of the Claude Academy course Building Effective Human-Agent Teams, starts with picking one AI tool that a team relies on. A chat assistant, a meeting notetaker, or the AI built into documents all count. After three questions, it identifies whether the tool is a personal tool or closer to a teammate today, what the team is probably re-explaining or losing because of that, and the smallest change that would move it one step toward teammate.